`sub` and `aud` are the claims of a Kubernetes projected token that a Claude API Workload Identity Federation (WIF) rule matches. `sub` has the form `system:serviceaccount:<namespace>:<service-account>`, and `aud` is the audience set on the projection. For service account `inference-worker` in namespace `inference`:

```json
"match": {
  "subject_prefix": "system:serviceaccount:inference:inference-worker",
  "audience": "https://api.anthropic.com"
}
```

Writing `system:serviceaccount:inference:*` makes `subject_prefix` a prefix match through its trailing `*`. Use that form only if every service account in the namespace should map to the same Anthropic service account.